One codebase, several screens: a tech lead wants her team's Zoom App to show a dashboard outside calls, a meeting panel during them and a video layout when it controls rendering, without guessing which applies.

The Zoom Apps SDK reference in the partner-built Zoom plugin, in Anthropic's knowledge-work-plugins repository, gives a pattern for detecting context at runtime. The app imports `zoomSdk` from `@zoom/appssdk`, calls `config()`, and switches on `runningContext`, the property naming the surface where it is loaded:

```javascript
import zoomSdk from '@zoom/appssdk';

async function init() {
  const config = await zoomSdk.config({
    capabilities: [
      'getMeetingContext', 'getUserContext', 'getRunningContext',
      'connect', 'postMessage', 'onConnect', 'onMessage',
      'shareApp', 'runRenderingContext'
    ],
    version: '0.16'
  });

  switch (config.runningContext) {
    case 'inMeeting':
    case 'inWebinar':
      initMeetingUI();
      break;
    case 'inMainClient':
      initDashboardUI();
      break;
    case 'inImmersive':
    case 'inCamera':
      initLayersUI();
      break;
    default:
      initFallbackUI();
  }
}
```

Any other context, such as `inPhone` or `inChat`, gets the fallback UI.